**Q: My analysis from `/employment-legal:worker-classification` has red, yellow and green marks in it. What do they mean, and which part should I read most carefully?**

Those marks belong to the gap analysis, which the skill in Anthropic's claude-for-legal repository calls its most important output. It compares the structure you intended with what the researched tests say the arrangement actually is. A 🔴 marks a factor that conflicts with the intended classification, cites the specific test language, and signals a significant misclassification risk if the engagement proceeds as described. A 🟡 marks a weaker point under a test, one that is not disqualifying alone but increases risk when combined with other factors. A ✅ marks a factor that supports the intended classification and raises no issue.